**Message in place of a record: a hard stop in domain proof**

A message in place of a record is one outcome of the **Prove your domain** dialog box for a Linked billing app (Claude Platform OAuth, beta). The Claude Console shows text where the DNS TXT record would normally be; one example says that the organization already has 20 domain names. The developer can't continue until the matter it describes is resolved, and Anthropic support is the place to get help.